**Q: I'm writing the PAC rules for Claude Desktop on 3P. What should the file return for our inference endpoint? I planned on SOCKS, or a proxy with DIRECT as a fallback.**

For the inference endpoint, the proxy auto-config file named by `egressProxyPacUrl` should return an HTTP proxy in this form:

```
PROXY host:port
```

Returning `DIRECT`, or returning only a `SOCKS` entry, counts as no proxy, so the SOCKS plan won't work. The fallback plan has a cost as well. If `DIRECT` follows a proxy that is down, new Code sessions skip the proxy fully until it is back. Decide whether that bypass is acceptable before you list `DIRECT` after the proxy.